**Custom skills on a self-hosted Claude Managed Agents server**

Custom skills are the way to give an agent skills on a self-hosted Claude Managed Agents server. The prebuilt skills that appear in the examples of the hosted Skills guide aren't available there, so you upload skills of your own in their place. Each skill's files belong together in one top-level folder, laid out as in this path:

```text
my-skill/SKILL.md
```